The Managed Agents: Linear quickstart in Anthropic's claude-quickstarts repository is a stateless webhook bridge on Linear's Agent Platform. It works in two steps. First, an `AgentSessionEvent` creates a Claude Managed Agents session, and the Linear session ID and organization ID are stored in that session's metadata. Later, the `session.status_idled` webhook reads the metadata back and uses it to post the reply as a comment in Linear.